`instructions` is not allowed in the `compact_20260112` edit on a Claude API message thread, but it is accepted once you send the full conversation without `thread`. That is one alternative to retrying when threshold compaction (beta) yields no summary. The other is writing the summary yourself, which is ruled out while an async tool call is running, since a thread built on your summary would not contain the call. With a running call and `stop_reason` `"refusal"`, send the full conversation without `thread`.